`chat_metrics` and `chat_cowork_unified_metrics.chat` never share a user's project activity for a given day when Claude Enterprise Analytics API user activity is filtered by project. If the user sent a chat message in Chat and Cowork unified (claude.ai chat with Cowork's features) that day, all their project activity goes to `chat_cowork_unified_metrics.chat`; otherwise it goes to `chat_metrics`. The filter takes classic project IDs only, and an ID that starts with `chan_` returns a 400 error.